**The `Plugin` keybinding context**

`Plugin` is the Claude Code keybinding context for the plugin dialog, where you browse, discover and manage plugins. It contains three actions. `plugin:toggle` (default Space) toggles plugin selection. `plugin:install` (default I) installs the selected plugins. `plugin:favorite` (default F) favorites the selected plugin so that it sorts near the top of the Installed tab. Rebind any of them in a `Plugin` block of `~/.claude/keybindings.json`.